"Tell me when anyone decides we can live without a safeguard," says the operations director of a subtitle-translation agency that runs its drafts through Claude. At the moment she finds out only if someone mentions it in chat.

In Security posture, that decision is an attestation with the status `accepted_risk`: a person accepts the risk of not meeting a security control. The Compliance API Activity Feed records it, and a rule in the agency's security information and event management (SIEM) system can send it to a second person for review:

```sql
type == "org_security_control_attestation_updated"
AND status == "accepted_risk"
AND actor.type != "system_actor"
```

The last line matters. An automatic change, such as an attestation that ended (`lapsed`), keeps the `status` value but is not an acceptance. The query follows no particular language, so it needs translating for the SIEM in use.